Nearly all Claude Sonnet 5.5 replies to prompt-based JSON requests became usable in testing, with no shift in accuracy, through one scanning routine. It rejects responses with `stop_reason: "max_tokens"` and looks solely at `text` blocks. Each `{` or `[` is a candidate start, and once a value parses, scanning jumps past it, which keeps inner objects from counting on their own. If the result lacks the expected fields, one retry follows. The value the routine keeps is the last JSON value in the response.